Several crypto transactions are missing from the company's accounting system, and an operations specialist has to work out which ones never arrived. The TRES Finance ERP Post-Sync report, which shows what TRES sent to the ERP, is the tool for this. The tres-report-advisor report catalog in the TRES Finance plugin for Claude Code lists failed sync investigation as one of its uses and gives the method: filter status = "failed".

He exports the report and applies that filter; Sync Status and Error Message are among its columns. The catalog names two further uses. One is sync reconciliation, where the report is compared against the ERP itself, and the other is serving as an ERP audit trail.